**Q: We've used `:master` scopes for Zoom Rooms locations, so I was going to do likewise for creating and editing room tags. Those have master variants too, don't they?**

They don't. The Zoom Rooms Tags endpoints are listed only with `:admin` scopes in the granular OAuth scopes reference of the Zoom plugin, part of Anthropic's knowledge-work-plugins repository. The four scopes for managing the tags themselves are:

- `zoom_rooms:read:list_tags:admin` for "List all Zoom Room Tags"
- `zoom_rooms:write:tag:admin` for "Create a new Zoom Rooms Tag"
- `zoom_rooms:update:tag:admin` for "Edit Tag"
- `zoom_rooms:delete:tag:admin` for "Delete Tag"

Zoom Rooms Location endpoints do appear with both suffixes, but that pairing does not carry over to tags.